**What do I gain by splitting a research job across subagents?**

*One-line sales pitch, please. Claude Managed Agents, six market reports to digest.*

Concurrency and a small coordinator context. In a multiagent session of Claude Managed Agents (beta), the coordinator agent delegates pieces of work, and each piece runs in its own thread (an isolated event stream) with a fresh context window. Those threads run in parallel in the same container, so the six reports can be read at the same time by six subagents. Only each subagent's report comes back to the coordinator. The pages that the subagents read stay in their own threads, which leaves the coordinator with six summaries to combine.